**Where does a replacement MCP tunnel connect token go on Docker Compose?**

*Our Claude Enterprise MCP tunnel runs on Docker Compose and the connect token leaked. I have the new one. Which file, and with what permissions?*

It belongs in `data/connect-token` in the install's deployment directory, with mode `0400` and both owner and group set to `65532`. Run this from that directory:

```bash
(
  sudo -v && printf 'Connect token: ' && read -rs TOKEN; echo
  [ -n "$TOKEN" ] && printf %s "$TOKEN" |
    sudo install -m 0400 -o 65532 -g 65532 /dev/stdin data/connect-token &&
    sudo ls -l data/connect-token
)
```

The final listing should show the current time and a size above zero. After that, the `tunnel-client` service has to be recreated.